**`RemoteTrigger` and permission prompts**

`RemoteTrigger` is the tool behind Claude Code's `/schedule` command, which manages cloud scheduled tasks (research preview). In an interactive session in Manual mode, Claude Code shows a permission prompt before Claude saves, changes or runs a scheduled task. Putting `RemoteTrigger` in your allow rules does not suppress that prompt. Switching the session to auto mode does stop it, with a trade-off: a classifier model then allows or blocks most actions in your place.